# Design note: turning on Quick setup for Claude Code cloud sessions

**What the setting is.** Quick setup is a Claude Code organization setting that takes steps out of members' GitHub and environment setup. Team and Enterprise plans have it off by default. An Owner enables it with the **Quick setup** toggle at **Organization settings > Claude Code** (claude.ai/admin-settings/claude-code).

**What members see once it's on.**

| Area | With Quick setup on |
| :- | :- |
| `/web-setup` | Members can use it to connect GitHub; the command is hidden while the setting is off |
| Claude GitHub App | Browser onboarding skips the install prompt |
| First environment | Browser onboarding creates the **Default** environment instead of showing the environment form |

The `/web-setup` command sends a member's local `gh` CLI token to their Claude account. An environment is the saved configuration for a session's network access, environment variables, and setup scripts.

**A consequence to plan for.** Whether the Claude GitHub App is installed on a repository still affects how `claude --cloud` gets the code. With feature-flag fetching on, Claude Code can bundle the local repository and upload it for the cloud session. It does so, for example, for a repository with no git remote, and for a github.com repository that lacks the Claude GitHub App, even when the member connected GitHub through `/web-setup`. Organizations with the HIPAA configuration applied are an exception: Claude Code refuses to upload a local repository, and `/web-setup` can't be used.

**Avoiding the upload.** Bundles come with their own requirements, such as size limits. For a repository hosted on GitHub, a member can skip all of them by pushing the branch, installing the Claude GitHub App on that repository, and starting the session again so that `claude --cloud` clones from GitHub.